Asking the user what stage the process is in is Claude's instructed fallback when someone requests process correspondence without naming a letter type. If the request does name one (IOI, final bid or management meeting invite), the instruction is to use that type. This rule belongs to `/process-letter`, a command in the Investment Banking plugin of Anthropic's GitHub repository anthropics/financial-services, whose argument hint reads "[IOI or final bid]". The command file words the rule as follows:

```markdown
If a letter type is specified (IOI, final bid, management meeting invite), use it. Otherwise ask the user what stage the process is in.
```